**One model, two ID strings across clouds**

A managed detection company, verified through Anthropic's verification programs, runs its alert summarizer on several clouds. The developer hard-coded a single model name, and is now adding an Amazon Bedrock deployment using the same string.

Claude Mythos 5 needs a different model ID there. The model ID is the string that selects the model in a request, and Amazon Bedrock puts `anthropic.` in front of it:

| Platform | Model ID |
| :-- | :-- |
| Claude API | `claude-mythos-5` |
| Microsoft Foundry | `claude-mythos-5` |
| Claude Models on Google Cloud (Google managed) | `claude-mythos-5` |
| Claude Models on Google Cloud (Anthropic managed) | `claude-mythos-5` |
| Amazon Bedrock | `anthropic.claude-mythos-5` |

Four of the five platforms share the plain ID. The fix is to move the string into per-platform configuration and set `anthropic.claude-mythos-5` for Amazon Bedrock alone.